Months after connecting a podcast network's episode-archive MCP server to Claude, an engineer prepares to rotate the tunnel token. She plans to reuse the identity token from install day, and her checklist ends with "revoke the API token used for setup."

Both steps need changing. In a Docker Compose deployment of MCP tunnels on Claude Platform (research preview) with programmatic access, the setup component authenticates with Workload Identity Federation, so no API token exists to revoke. Federation tokens are short-lived, 1 hour by default, and expire automatically.

The saved `ANTHROPIC_IDENTITY_TOKEN`, an OIDC JWT, will have expired since install. She must mint a new one from her environment's identity provider before re-running setup. With the federation rule ID and organization ID exported and `--token-version` incremented in `docker-compose.yaml`, she continues:

```bash
export ANTHROPIC_IDENTITY_TOKEN=...
docker compose run --rm setup
```